`/claude-api` accepts instructions in ordinary language for work involving Claude Opus 5.6. To start fresh:

```text
/claude-api build a small app that uses claude-opus-5-6
```

To update prompts while keeping control over each fix:

```text
/claude-api update this project’s prompts for claude-opus-5-6. Only fix behavior that I confirm.
```

The command can also migrate an existing project to `claude-opus-5-6`, or list what would break in the move without editing any code.